**Can I limit which destinations the MCP tunnel pod connects out to? Anthropic Helm chart.**

Yes, through the chart's NetworkPolicy values. Turn on `networkPolicy.egress.enabled: true`, then fill `networkPolicy.egress.mcpServers` with pod label selectors or CIDR ranges that cover every upstream MCP server the proxy forwards to.

The connection from the cloudflared container to the tunnel edge isn't governed by that list. It is allowed separately, through `networkPolicy.egress.cloudflaredEgressCIDRs`.

Inbound traffic needs no action from you: the chart ships with `networkPolicy.ingress.enabled: true`, which denies ingress to the proxy pod by default. Egress restriction is the additional, opt-in step. This applies to MCP tunnels on Claude Platform, currently in research preview.